The Claude Console's **Spend limits** page (`platform.claude.com/spending/spend-limits`) lets an organization on Claude Models on Google Cloud (Anthropic managed) set limits below its usage tier's cap. **Monthly spend limit** restricts the whole organization. Until it is set, it displays the tier's cap, or **No limit set** if the tier has none. Individual workspaces can have limits too, except for the Default Workspace. A limit requires at least one recipient for spend limit emails, and the Claude Console asks for one when none has been added.